Jun's design team is moving some buttons in a music app and touching nothing on the servers. He asks counsel which of the usual questions even apply to a change this small.

The default framework of the launch-review skill, in the product-legal plugin of Anthropic's claude-for-legal repository, gives each of its first three categories a key question and an auto-skip condition. Category 1, contractual commitments, asks whether the launch conflicts with any customer-facing promise (ToS, SLA, marketing), and is skipped if there are no customer-facing changes. Category 2, privacy, asks about new data collection, a new purpose or new sharing, and is skipped if there are no data changes. Category 3, security, asks about new attack surface, new data at rest or new access patterns, and is skipped if the change is UI-only with no backend change. Jun's redesign meets that third condition.